Suppose a Ruby service authenticates to the Claude API with a service account key whose scope is the organization. Its requests have to include a workspace ID, and the same holds for an organization-scoped personal key. With the Anthropic Ruby SDK, that ID goes in the request header called `anthropic-workspace-id`. Other authentication options exist too, including Workload Identity Federation.